**What goes in my runner Dockerfile so it trusts a self-hosted Agent Proxy?**

For Claude Code's self-hosted Agent Proxy (public beta), place `interception-ca.crt` and `serving-ca.crt` beside the Dockerfile. With a proxy on a VM, the CA script left them in `/etc/agent-proxy`; take those two `.crt` files and nothing else from that folder. Insert these lines ahead of `ENTRYPOINT` and any `USER` line:

```dockerfile
COPY interception-ca.crt serving-ca.crt /usr/local/share/ca-certificates/agent-proxy/
RUN cd /usr/local/share/ca-certificates/agent-proxy \
 && ! grep -q 'PRIVATE KEY' ./*.crt \
 && (for f in ./*.crt; do [ "$(grep -o -- '---BEGIN' "$f" | wc -l)" = 1 ] || exit 1; done) \
 && chmod 755 . && chmod 644 ./*.crt \
 && update-ca-certificates \
 && cat ./*.crt > /etc/ssl/agent-proxy-cas.pem \
 && chmod 644 /etc/ssl/agent-proxy-cas.pem
ENV NODE_EXTRA_CA_CERTS=/etc/ssl/agent-proxy-cas.pem \
    SSL_CERT_FILE=/etc/ssl/certs/ca-certificates.crt \
    REQUESTS_CA_BUNDLE=/etc/ssl/certs/ca-certificates.crt
```

They update the system bundle, join the proxy's certificate authorities into one PEM file, and point programs at both.